**Q: I assume the Risotto plugin for Claude can search our knowledge base and also pull up people, not just tickets. Have I got that right?**

That's correct. The Risotto plugin listed in the Claude marketplace includes search_knowledge, the tool for searching the knowledge base. Three further tools handle organizational lookups: list_departments lists departments, find_users finds users, and get_user_profile retrieves a user's profile. These four sit alongside the plugin's ticket tools, such as list_tickets and get_ticket, and they match two of the activities that the marketplace listing describes, namely searching your knowledge base and looking up users directly from your AI workflow.